**Worked example: placing a Managed Agents workload that uses Claude Mythos 5.2**

A team wants to run Claude Mythos 5.2 in Managed Agents with preserved thinking, the feature that determines which thinking blocks from earlier turns the model can use. Two filters identify the eligible platforms.

**Filter 1: the API.** Three platforms list preserved thinking for Managed Agents. They are the Claude API, Claude Models on Google Cloud (Anthropic managed), and Claude Platform on AWS. Both Amazon Bedrock offerings, the Google-managed Google Cloud offering, and both Microsoft Foundry hostings drop out, because their listings cover only the Messages API.

**Filter 2: the model.** Claude Platform on AWS offers the feature through Managed Agents and the Messages API for Claude Fable 5.2, Fable 5.1, Opus 5.6, Opus 5.5, Sonnet 5.6, Sonnet 5.5, and Haiku 5.5. No Mythos model appears among them, so this platform is eliminated too.

**Result.** The Claude API and Claude Models on Google Cloud (Anthropic managed) remain. On each, both APIs have preserved thinking for the complete set of nine: Claude Fable 5.2, Mythos 5.2, Fable 5.1, Mythos 5.1, Opus 5.6, Opus 5.5, Sonnet 5.6, Sonnet 5.5, and Haiku 5.5.

**Variation.** With Claude Fable 5.2 in place of Claude Mythos 5.2, all three platforms from the first filter would pass.

**One behavior to plan for.** Requests to Claude Mythos models fall under the account-standing rule. When a thinking block was produced by another account that has since lost good standing, the API may remove it, and the request still returns an answer, written without that reasoning.